The office manager of a small veterinary clinic keeps appointment reminders in a Ruby script and would like Claude to word them more warmly. Her first idea is to assemble web requests by hand, because she assumes there is no ready-made Ruby library.

Anthropic publishes one. The Anthropic Ruby SDK supports the Claude API and ships as a gem named `anthropic`. Installing it takes one command:

```bash
gem install anthropic
```

The script then loads it with `require` and creates a client, the object through which requests to Claude are sent:

```ruby
require "anthropic"

client = Anthropic::Client.new
```

The gem name and the required name are the same word, `anthropic`. Called without arguments, `Anthropic::Client.new` takes its credentials from the environment, for example from `ANTHROPIC_API_KEY`, so the reminder script contains no key.